**Q: Is there a cap on how many ranges a Claude API IP allowlist can hold? How would I know I've hit it?**

There is a cap. If a request would make the list grow past the most ranges it can hold, the Claude API's beta IP Allowlist returns `ip_allowlist_too_many_ranges` with HTTP status 400. The `details` object states the limit:

```
error_code: "ip_allowlist_too_many_ranges"
max_ranges: number
```

`max_ranges` is the most ranges the list can hold. This limit concerns the size of the whole list. A similarly named error, `ip_allowlist_too_many_changes`, concerns how many ranges a single request adds and removes, and it reports a different number, `max_changes`.